**Keeping one copy of a skill's instructions in the conversation**

The same Agent Skill instructions can show up more than once in a conversation when a skill that is already in context gets loaded again, whether the model or the user requests it. An agent can avoid the repetition by keeping a record of the skills activated during the current session and declining to inject one a second time. This session-level tracking is called deduplicating activations, and it is a suggestion for implementers to consider.